**Adaptive thinking can leave a test with nothing to check**

Adaptive thinking (`"type": "adaptive"`) on a model such as `claude-opus-5-6` allows Claude to skip thinking when a prompt is easy. That matters for a prefix check test, which looks for changes before a thinking block and so needs such blocks to exist. Choose prompts that make Claude think, and verify that the first Claude API response contains a `thinking` block. If a deliberate change produces no `input_transformations` entries (beta header `thinking-binding-controls-2026-08-01`), check whether the history holds a thinking block.